Trimming adjectives from the system prompt did nothing for the monthly bill of a cinema chain's refund agent, and its developer can't see why.

Anthropic's tau2-bench retail measurements, a multi-turn agent workload with prompt caching on, offer an explanation. There, cost per task was set by the number of turns in a conversation and by the cached prefix that each turn re-reads. Wording did not set it. In the first search with the Claude API skill's `hillclimb` command, prompt edits changed behavior but brought no durable gain. The savings came from two other levers: lowering effort to `low` on Claude Opus 5, and then moving to Claude Sonnet 5 at `low`. Each was confirmed by its mechanism in the usage data. The finding covers that workload only, so the developer should test effort and model on her own refund conversations.